A platform lead named Tomasz keeps his GitHub Enterprise Server on an address that only resolves and routes inside the company network. His developers use Claude Code cloud sessions on self-hosted runners, and he wonders whether the hosted screen for choosing a repository can reach that server through something he runs.

The piece designed for this is the SCM connector in the self-hosted orchestrator, the optional process that starts runners as sessions queue. Its design is a standing WebSocket connection from the orchestrator to Anthropic's control plane. Through it, hosted pre-session flows such as the repository picker and the branch or ref resolver would reach a GitHub Enterprise Server host routable only from inside the network.

Tomasz can't build on it, though: the connector isn't available, and its `--scm-connector-*` flags should stay unset. Self-hosted environments themselves are in public beta on Team and Enterprise plans.